Lena maintains a FHIR server in Python and must reject requests that a token doesn't permit, whichever scope style the client used. The fhir-developer skill in Anthropic's Claude for Healthcare plugin has a FastAPI example in smart-auth.md. Its `parse_smart_scopes` function matches each SMART scope, converts v1 words to v2 letters and collects permissions per resource:

```python
match = re.match(r'(patient|user|system)/(\w+|\*)\.([cruds]+|read|write|\*)', scope)
if match:
    context, resource, perms = match.groups()
    if perms == 'read': perms = 'rs'
    elif perms == 'write': perms = 'cud'
    elif perms == '*': perms = 'cruds'
```

Then `check_scope` unions the resource type's permissions with those of the `*` wildcard and raises HTTP 403 if the required letter is missing:

```python
allowed = permissions.get(resource_type, set()) | permissions.get('*', set())

if required not in allowed:
    raise HTTPException(status_code=403, detail=f"Insufficient scope. Required: {resource_type}.{required}")
```

Here `required` is the action's letter, such as `s` for search.